The head of a clinical research team asks IT to give her staff Claude Opus 5.6 in their desktop app. The team works with patient data, and IT has so far kept prompts away from Anthropic by running inference in Google Cloud.

That setup is Claude Desktop on third-party (3P), the deployment mode that routes inference through a provider the organization configures, in this case Google Cloud's Agent Platform. The choice of model matters there. Some Claude models, such as Claude Opus 5.6, require data sharing unless the organization's Google Cloud project is approved to use them with zero data retention. Data sharing gives Anthropic access to users' prompts to that model and to the model's responses.

IT first finds out whether the project has that approval. Without it, offering Claude Opus 5.6 on Agent Platform means turning on data sharing and giving Anthropic that access.